**How `ant apply` reads an agent's Markdown file**

`agents/summarizer.md` shows the format that `ant apply` (Anthropic's `ant` CLI, 2.18.0 or later) uses for a Managed Agents agent. The YAML frontmatter, the block between the `---` lines, is the agent config, with fields such as `name`, `model` and `tools`. The Markdown text after that block becomes the system prompt.

```markdown
---
name: Summarizer
model: claude-sonnet-5-6
tools:
  - type: agent_toolset_20260401
    default_config: {permission_policy: {type: auto}}
    configs:
      - {name: web_fetch, enabled: false}
      - {name: web_search, enabled: false}
---

You are a helpful assistant that writes concise summaries.
```